**Planning note: an agent that has to finish before the morning meeting**

An operations team runs a Claude API agent that compiles an overnight summary, and the summary sometimes arrives late. The word "slow" hides two separate questions here, and the Claude Platform documentation answers them on different pages.

*Question one: has the model been told that there is a clock?* Guidance on telling a Claude model that time matters, and on showing it how much time has elapsed, is on the Cost Optimization page. A developer who looks only for pages with "latency" in the title could miss it. The address is `https://platform.claude.com/docs/en/about-claude/models/optimizing-for-cost-and-intelligence.md`.

*Question two: how long do the responses take, and what shortens them?* The Reduce Latency page explains how to measure latency and lists the ways to reduce it. Its location is also easy to guess wrong, because it is filed under `test-and-evaluate/strengthen-guardrails`: `https://platform.claude.com/docs/en/test-and-evaluate/strengthen-guardrails/reduce-latency.md`.

*Plan.*

1. Measure latency in the way the Reduce Latency page describes, so that later changes have a baseline.
2. Go through that page's list of reductions and mark the ones that apply to the nightly job.
3. Revise the agent's prompt with the Cost Optimization guidance on time and elapsed time.
4. Before changing the model or the effort level, read the cost-per-task comparisons across effort levels and models on the same Cost Optimization page.

The finance side of the team has a reason to read that page too. Besides the comparisons, it covers measured cost levers, what caching and batching save, budget controls, and guidance for setups that use more than one model.